**When Claude usage in a Slack workspace stops being billed**

A Claude organization stops being billed for Claude usage in a paired Slack workspace once that pairing is revoked, and replies in the workspace's channels end with no delay. Because the same step permanently deletes the workspace's Claude data, it isn't a temporary pause. In Claude Tag admin settings the step is **Disconnect**, on the workspace's row under **Connected workspaces** at **Claude's access > Channels > Slack**.